After listing the genes that differ between two clusters, a scientist with a flow cytometry background asks the question she cares about more: which surface markers differ between those same cells?

Her CITE-seq data includes antibody-derived tags for surface proteins alongside RNA, and totalVI models both. According to the totalVI reference in the scvi-tools skill of Anthropic's Bio-Research plugin, protein differential expression uses the same call as RNA with one extra argument, `mode="protein"`:

```python
de_protein = model.differential_expression(
    groupby="leiden",
    group1="0",
    group2="1",
    mode="protein"
)
print(de_protein.head(20))
```

The other arguments are unchanged from the RNA comparison: `groupby="leiden"` uses the Leiden cluster labels, and `"0"` and `"1"` are the two clusters being compared. The final line prints the first 20 rows of the protein results.